**The Claude collection in the Claude Help Center**

The Claude Help Center arranges its articles in collections, which are groups of articles on a shared subject. One of them is named simply "Claude", and its address is https://support.claude.com/en/collections/4078531-claude. Its stated purpose is to help people get started with Claude across three areas of use: everyday conversations, projects, and files.

The Claude collection lists 97 articles. They are divided among seven smaller collections:

| Collection | Articles |
|---|---|
| Get started with Claude | 8 |
| Account management | 17 |
| Conversation management | 12 |
| Features and capabilities | 44 |
| Personalization and settings | 6 |
| Troubleshooting | 4 |
| Usage and limits | 6 |

These seven counts add up to the total of 97. Features and capabilities is the largest group, holding 44 articles, a little under half of the whole. Account management comes second with 17, and Conversation management is third with 12. Troubleshooting is the smallest, at 4 articles, while Personalization and settings and Usage and limits have 6 each.

Two similar labels are worth keeping apart. "Get started with Claude across everyday conversations, projects, and files" is the description of the entire Claude collection. "Get started with Claude" is also the title of one group inside it, the first one listed, which contains 8 of the 97 articles.